YUV I420 is the format of raw screen share frames from the Zoom Meeting SDK. A frame has three planes. The Y plane holds luminance and is width * height bytes. The U and V planes hold chrominance, and each is (width/2) * (height/2) bytes. The Windows screen share example in the partner-built Zoom plugin, in Anthropic's knowledge-work-plugins repository, computes the sizes this way:

```cpp
unsigned int ySize = width * height;
unsigned int uvSize = (width / 2) * (height / 2);
```